QuickStart is a plugin listed in the Claude marketplace, at claude.com/marketplace/plugins/quickstart. The tagline on its listing reads "AI-powered accounting", and the page carries an "Add to Claude" link. The listing says that the plugin brings a company's financial information, such as its accounting and banking, into Claude, and it names early-stage tech startups as the intended users.